A skill in Claude Cowork is a reusable playbook, stored as a folder of files and resources, that teaches Claude how to do a specific kind of work the way the user wants it done. When the user starts a task that matches the skill, Claude loads the playbook and follows it. Cowork can act on a user's behalf, and skills are how the user gets it to do that work the way it should be done.